**Q: I'm on Max. Claude Tag for my Slack?**

No. Claude Tag, the product that lets people tag `@Claude` in Slack channels and hand it work, isn't available on any individual plan, and that covers Free, Pro, Max, and Ultra. It comes with Team and Enterprise plans only. There is a second condition as well: it must be on Anthropic's first-party service, because Claude Tag isn't available for third-party deployments. If your company has a Team or Enterprise plan directly on Anthropic's service, it can pair its Slack workspace with its Claude organization to start using Claude Tag.